Reading earlier reports, a portfolio manager was annoyed to find figures collected at the back and sentences that sent her to a spreadsheet for the numbers. She asks her research colleague whether the new report on a company will do the same.

Her colleague uses the initiating-coverage skill from the equity-research plugin in Anthropic's financial-services GitHub repository. Its Task 5 (Report Assembly) workflow tells Claude to embed all 25-35 charts throughout the initiation report, and to extract and include every table, with 12-20 tables as the minimum. The charts come from Task 4, and the financial tables are extracted from the Excel model.

The workflow treats both of her complaints as mistakes. Charts are to be interspersed every 200-300 words, each placed right after the paragraph on its topic, and a line such as "See financial model for details..." is on the list of things never to write.